# Troubleshooting Update Federation Rule errors in the Claude API

This entry covers failures from the beta endpoint `POST /v1/organizations/federation_rules/{federation_rule_id}`, which partially updates a federation rule. Such a rule is part of workload identity federation and binds an external OIDC identity to Anthropic. Several different causes share status 400, so compare the request with each one.

**400: the rule is archived.** An archived rule can no longer be updated. Create a new rule instead of retrying.

**400: a reference is invalid.** Every service account and workspace named in the request has to exist in your organization. Look for a mistyped ID, or one copied from a different organization.

**400: `workspace_id` was sent for a multi-workspace rule.** This parameter swaps the rule's one workspace enablement for another and removes the previous one. When the rule is enabled for more than one workspace, the parameter is refused, and the change belongs in the `/federation_rules/{federation_rule_id}/workspaces` sub-resource.

**400: `attributes` is not empty.** The parameter is intended for CEL expressions of the form `{name: expr}` that extract named values from claims, and null clears them. It is not supported yet, so any non-empty map fails. Remove it from the body.

**409: the name is taken.** `name` is the rule's slug (lowercase, digits, hyphens, 1 to 255 characters), and no two rules in one organization may share it. Pick another slug.

**403 with `sandbox_egress_restricted`.** This code is specific enough to be worth checking for. It appears in the response body as the value of `error.details.error_code`.

The general HTTP errors that any Claude API method can return are also possible on this endpoint.